Python and `ant` CLI examples from Anthropic's hosted Managed Agents guides reach a parking-app developer's self-hosted Claude Managed Agents server with no edits. The cURL examples that she pastes into the same terminal never arrive there.

The SDK and the CLI read the server address from `ANTHROPIC_BASE_URL` and the key from `ANTHROPIC_API_KEY`, so their examples call her server in the terminal where both variables are set. For the quickstart stack, she set them from the directory that holds `.env`:

```bash
export ANTHROPIC_BASE_URL=http://127.0.0.1:8400
export ANTHROPIC_API_KEY=$(grep '^CMA_SERVER__API_KEY=' .env | cut -d= -f2)
```

The cURL examples name `https://api.anthropic.com` directly in the URL. Before running one, she replaces that address with `$ANTHROPIC_BASE_URL`. She also keeps Claude Code and `docker compose` out of that terminal, because they read the same variables.